Retrying without the credit is one way to recover when the Claude API answers 400 to a Messages API request that redeems a fallback credit from a `limited` Claude Managed Agents sandbox. A developer can perform that retry in their own code, but two tools make it automatically: the Claude Agent SDK and Claude Code. The sandbox behavior described here belongs to the Managed Agents beta, whose header is `managed-agents-2026-04-01`.